The migration checklist for a subtitle-translation service has two items marked "maybe skip": rewriting prompts, and re-testing how hard the model should think. The team is moving from Claude Fable 5 to Claude Fable 5.1 and has time for one.

Skip the rewrite and keep the test. Prompts written for Claude Fable 5 should perform well on Claude Fable 5.1 without changes, though a handful of behavioral differences are worth watching for. The effort sweep, in which the team runs its evals at each effort level, does need repeating. Effort level names don't correspond to the same amount of thinking across models, so the level that won on Claude Fable 5 may not be the best choice now. Begin at the default `high`, then test `low`, `medium`, `xhigh` and `max` on the service's own subtitle samples.